**Am I right that the NightVision plugin for Claude only responds to plain-language prompts, with no commands for calling a feature directly?**

No, it supports both. The NightVision plugin, which brings NightVision's security scanning into the development workflow, accepts natural-language prompts and also lets you invoke each of its four core skills directly. The skills are Scan Configuration, Scan Triage, API Discovery and CI/CD Integration, and their commands, in the same order, are:

```
/scan-configuration
/scan-triage
/api-discovery
/ci-cd-integration
```

So to work through scan results you can either write "Triage the results from my latest NightVision scan" or call `/scan-triage` yourself.